**Q: Got an Account's ID, want its related records. Can I skip writing a query?**

You can. The Salesforce REST API has an endpoint that traverses a relationship starting from one record, so no SOQL (Salesforce's query language) is needed:

```
GET /sobjects/{type}/{id}/{relationshipName}
```

The salesforce-api skill in Anthropic's claude-tag-plugins repository notes that it works in both directions: it returns either child records or the parent record, depending on the relationship named in the path. The last segment is the relationship name rather than the object name. For an Account's Contact records that name is `Contacts`:

```
GET /sobjects/Account/{id}/Contacts
```

Child relationship names appear in the parent object's full describe, under `childRelationships[].relationshipName`.